**Q: I want to add one header to an existing telemetry destination managed by the Anthropic Terraform provider. I figure I just add it to the map and Terraform picks up the edit?**

A: Editing the map isn't enough. Terraform never stores `headers_wo` on `anthropic_telemetry_destination`, so it can't tell that the value changed. To add, change or remove a header, change the configuration and also change `headers_wo_version`, which can be any number.

```terraform
headers_wo_version = 2
```

When that number changes, the provider sends every configured header in place and removes the others. Keep your existing headers in the map alongside the new one, because any header left out is removed. The `headers_wo_version` value itself is not sent to the API.